A software vendor sells an operations dashboard that plots activity from each customer's Claude organization. Its setup guide has a blank at step one, because customers are organized differently and the person who must flip the switch is not the same everywhere.

The switch enables the Compliance API, and the responsible role follows the organization type:

| Organization type | Who enables it |
| --- | --- |
| Claude Enterprise | The primary owner, for every linked organization at once |
| Under Centralized Management | A parent organization owner |
| Eligible standalone Claude Console organization | An organization admin |

A Claude Enterprise customer therefore needs a single action from one person, with no separate request per linked organization. Other organizations, including those with Enterprise Frontier Safeguards, fall outside this table, and the guide should send them to Anthropic's Compliance API setup instructions.